**`requirements.txt` in riv2025-long-horizon-coding-agent-demo**

The `requirements.txt` file of riv2025-long-horizon-coding-agent-demo lists the project's Python dependencies. The core package is `claude-agent-sdk`, which runs Claude agent sessions. `boto3` is the AWS SDK used for CloudWatch, SSM and Secrets Manager, and `PyGithub` manages GitHub issues and PRs. OpenTelemetry (OTEL) trace propagation uses `opentelemetry-api`, while `aws-opentelemetry-distro` handles CloudWatch delivery. The relevant entries include:

```
claude-agent-sdk>=0.1.6      # Core: runs Claude agent sessions
boto3>=1.28.0                # AWS SDK (CloudWatch, SSM, Secrets Manager)
PyGithub>=2.8.1              # GitHub issue/PR management
opentelemetry-api>=1.20.0    # OTEL trace propagation
aws-opentelemetry-distro     # AWS ADOT for CloudWatch delivery
```